**Q: Claude Code says `reload failed, the previous version stays loaded` for my mod. Can I leave my broken edit for later since the old version keeps working?**

Only for a while. The line `reload failed, the previous version stays loaded: <reason>` means your mod continues running its last working version for now. That lasts until Claude Code next reloads all plugins, which happens, for example, when you run `/reload-plugins`. If your change still fails to load at that point, the last working version unloads too.

So don't run `/reload-plugins` hoping it clears the error while the code is still broken. Fix what the reason names and save the change first. A `reloaded` line shows that it loaded.